When assembling or trimming a conversation history for the Claude Messages API, check who speaks first. A history that opens with an assistant reply breaks the API's ordering rule, so dropping older turns must not leave one at the front. Whatever else the array holds, `messages[0]` needs `role: "user"`, as in this TypeScript SDK request:

```typescript
const response = await client.messages.create({
  model: "claude-opus-5-6",
  max_tokens: 16000,
  messages: [{ role: "user", content: "What is the capital of France?" }],
});
```